Porting Managed Agents (beta) event streaming from Python or TypeScript to Go takes more than capitalizing the method name. Those two SDKs stream a session's events with `client.beta.sessions.events.stream`, which suggests `Stream` in Go, but that guess is wrong. Next to `List` and `Send` under `client.Beta.Sessions.Events`, the Go streaming method is `StreamEvents`.